A scheduled deployment takes its state from the database, so restoring a backup of self-hosted Claude Managed Agents returns it to what the backup recorded. Archiving it, pausing it, or editing it after the backup doesn't carry over: it runs on the backup's schedule. For a backup taken on 0.20.0 or later, that work can restart as soon as a server does. The way to prevent it is to pause all scheduled deployments in the restored database before the server starts. Skip this for backups from earlier releases.